`example-mcp` is the kind of server name that avoids the `mcp_server_name_invalid` 400 error, which the Claude Messages API can return on Claude Opus 5.6 and Claude Sonnet 5.6 when the beta MCP connector is used. A suitable name for a Model Context Protocol (MCP) server is short and uses ASCII letters, digits, hyphens and underscores. The migration guides for those two models cover renaming a server in a running conversation.

```json
{
  "type": "url",
  "url": "https://example-server.modelcontextprotocol.io/sse",
  "name": "example-mcp",
  "authorization_token": "YOUR_TOKEN"
}
```